A developer running a travel-planning assistant on the Claude API has a bill that keeps climbing and a dozen ideas for shrinking it, with no sense of which to attempt first. Anthropic ranks the cost levers on Claude Platform in the order to try them:

1. Prompt caching
2. 1-hour cache duration
3. Input trimming
4. Tool search
5. Data files through code execution
6. Batch API
7. Prompt audit against the current model
8. Model upgrade
9. Lower effort
10. Re-running failures at higher effort
11. Asking for shorter answers
12. Raising `max_tokens`
13. Advisor
14. Orchestrator
15. Fast mode

The travel developer starts with caching and works downward, recording cost per task beside a quality score on tasks pulled from production logs. The multimodel strategies, advisor and orchestrator, come near the end because they are narrower levers. Fast mode sits last: it buys speed and saves nothing.